**The two intent channels of the `auto` evaluation**

The `auto` evaluation in Claude Managed Agents, where the server rules on each tool call, takes the developer's intent from two places: the text of `user.message` events and the description of a `user.define_outcome` event. Wording there can get a call allowed that would otherwise be denied, though certain calls are rated high-risk whatever it says. Untrusted end-user input that you relay in either place is read as your intent as well. Give `always_ask` to every tool you would not let that end user run without review.